A batch job at an agricultural co-op clears out test conversations from claude.ai and writes "done" beside each ID without reading the reply. The developer wants firmer evidence for each line.

The Claude Compliance API, whose delete endpoints serve Claude Enterprise organizations through a Compliance Access Key with `delete:compliance_user_data`, answers each successful delete with a small confirmation envelope. It has an `id` and a `type` discriminator, a value naming what happened. Delete chat returns:

```json
{
  "id": "claude_chat_01H5CWunD7RpVJ5bHa8RCkja",
  "type": "claude_chat_deleted"
}
```

The job should parse the body and write "done" only when `type` equals `claude_chat_deleted`. That value belongs to the chat endpoint; for Delete file, Delete project document and Delete project, look up the exact `type` in each endpoint's response schema in the API reference. A successful delete is permanent, with no recovery window.